**Beginner here. All my failed Claude API calls land in one catch block and look alike. Can the code itself see which error it got?**

Yes, through the `->type` property of `APIStatusException`. That exception class, whose full name in the Anthropic PHP SDK is `\Anthropic\Core\Exceptions\APIStatusException`, exposes `type` for programmatic error classification, so a program can branch on the kind of failure. A `"rate_limit_error"` and an `"overloaded_error"` are two of the types that it can report. The string is read with `$e->type?->value`:

```php
try {
    $client->messages->create(...);
} catch (\Anthropic\Core\Exceptions\APIStatusException $e) {
    if ($e->type?->value === 'rate_limit_error') {
        echo "Rate limited\n";
    }
}
```